Owen maintains software for a remote music school. He has written a class that can draw incoming frames, but nothing ever calls it, because he has not told the Zoom Video SDK whose video he wants or at what quality.

The missing step is a subscription. In the Zoom plugin's Linux Video SDK guide, code starts from an `IZoomVideoSDKUser`, obtained from a callback, and calls `GetVideoPipe()`, which returns an `IZoomVideoSDKRawDataPipe*`. It then calls `subscribe` with a resolution and a delegate:

```cpp
IZoomVideoSDKUser* user = /* from callback */;
IZoomVideoSDKRawDataPipe* pipe = user->GetVideoPipe();
pipe->subscribe(ZoomVideoSDKResolution_720P, new VideoRenderer());
```

Here `ZoomVideoSDKResolution_720P` is the example's resolution, and `VideoRenderer` is a class implementing `IZoomVideoSDKRawDataPipeDelegate`, the interface whose `onRawDataFrameReceived` method receives the user's YUV420 frames. Owen passes his own delegate in that position.